Cardboard, an AI video editor plugin in the Claude marketplace, is aimed at people and teams who need video without learning a timeline. Its listing names the audience at length: creators, bloggers, youtubers, podcasters, marketers, engineers, founders, designers, product managers, builders, editors, educators, small business owners and teams. These users describe the video they want and work on the edit in the chat.